**How to revoke tokens after someone signs in with Claude**

These steps apply to signing in with Claude, which is a Beta Service. A revocation request asks the revocation endpoint to end tokens that your app holds.

1. **Identify what to revoke with `token`.** A sign-in comes with no user profile, and you won't find a `connection_id` in its token response, so `token` is the parameter to send.

2. **Keep a public client's request to two parameters.** A public client, which sends no client assertion, includes only `client_id` and `token`. Adding `connection_id` or `user_profile_id` makes the revocation endpoint answer with `unauthorized_client`. The fix is to send `token`.

3. **Check whether the sign-in included `offline_access`.** That scope creates a sign-in connection between the person and your app, and the connection changes what a revocation ends.

4. **With `offline_access`, send a current token.** Use the connection's newest refresh token, or the access token that arrived with it. Either one ends the connection together with all of its access and refresh tokens. If the person has since signed in again with `offline_access`, a token from before that latest sign-in leaves the connection in place.

5. **Without `offline_access`, expect a narrower result.** No connection exists in this case. Sending the access token ends that one token and nothing else, and the response has an empty `revoked_connection_ids`. The empty value is the expected outcome for this kind of sign-in.